Kwame runs a three-person startup and has three Claude Code slash commands: one tidies a file's formatting many times a day, one looks over changes, and one studies how the whole system fits together. He wants to match each to a suitable model.

The plugin-dev plugin's frontmatter reference gives recommendations for the `model` field. It suggests `haiku` for simple, formulaic, low-complexity commands that need fast execution or are invoked frequently. It suggests `sonnet` for standard commands with balanced speed and quality, and `opus` for complex analysis, architectural decisions, deep code understanding and critical tasks. Its examples match Kwame's three:

```yaml
---
description: Format code file
model: haiku
---
```

```yaml
---
description: Review code changes
model: sonnet
---
```

```yaml
---
description: Analyze system architecture
model: opus
---
```